**Remote Control with feature-flag fetching off**

Remote Control in Claude Code can't be used when `CLAUDE_CODE_DISABLE_NONESSENTIAL_TRAFFIC` or `CLAUDE_CODE_DISABLE_FEATURE_FLAGS` is set. Both variables can stop Claude Code from fetching the feature flags that Anthropic uses to turn some features on. For `DISABLE_TELEMETRY` and `DO_NOT_TRACK`, the Remote Control requirements decide. With fetching off and Remote Control unavailable, messaging sessions beyond the current machine doesn't work, while messaging between sessions on the same machine continues to work.